Which partner products show up under "Agents and products" on Claude Marketplace?

The listings on Claude Marketplace's "Agents and products" page include these ten: Chainguard, Checkmarx, CrowdStrike Charlotte AI, Cyera, Doppel, Rubrik Code Guardian, Runlayer, Tanium Cloud, Tenable Hexa AI, and Tines 3B. Anthropic describes them as Claude-powered software products from its partners. An eligible organization can put a portion of its Anthropic commitment toward purchases from participating partners, though buying through Claude Marketplace is in limited preview. Some products also support linked billing, a beta option in which Anthropic bills the customer directly for the Claude usage in them.